**Q: I'm building a proxy that sits between Claude Code and Amazon Bedrock. What must it do with streaming responses?**

Pass them through untouched. Amazon Bedrock streams `InvokeModelWithResponseStream` responses in a binary event-stream format, labeled with this header:

```text
Content-Type: application/vnd.amazon.eventstream
```

Your gateway or proxy has to forward the response body and its headers, `Content-Type` included, exactly as Bedrock sent them. Rewriting the header makes Claude Code reject the response with an error starting `Bedrock streaming response has content-type`. Dropping the header while converting the body to server-sent events pushes Claude Code onto a slower non-streaming path. Forwarding the body and `Content-Type` unmodified fixes both the error and the fallback.